**An unanswered symlink write prompt in Claude Code's auto mode**

Four idle minutes at a symlink write's prompt stopped holding up the whole task with the release of Claude Code 2.1.361 on January 6, 2027. In auto mode in the terminal, Claude moves on to the remaining work once that time has passed, and it returns to ask about the write afterward. Users who do not want this set the variable `CLAUDE_CODE_DISABLE_AWAY_TIMEOUT` to `1`.